**How to read a group's roles with the Anthropic Terraform provider**

This procedure uses the `anthropic_rbac_group` data source of the Anthropic Terraform provider, which is public beta software. An RBAC Group is a role-based access control group, and the goal is to list the IDs of the RBAC Roles attached to one.

1. Declare the provider with `source = "anthropics/anthropic"`, its only official source address, and run `terraform init` to install it from the Terraform Registry.

2. Pass the group's ID to the data source. The String argument `rbac_group_id` is the only required one.

```hcl
variable "group_id" {
  type = string
}

data "anthropic_rbac_group" "example" {
  rbac_group_id = var.group_id
}

output "group_role_ids" {
  value = data.anthropic_rbac_group.example.role_ids
}
```

3. Read the result. The output above exposes `role_ids`, a List of String that holds the RBAC Role IDs attached to the RBAC Group.

4. Check for `null` before drawing a conclusion. A `null` in `role_ids` does not say that the group has no roles. It means that role data was temporarily unavailable. Retry the read to tell this case apart from an empty list.

5. Make any change to the roles elsewhere. Role attachment is read-only on this API, so `role_ids` can be read but not set. Roles are attached to a group in the admin settings, where attachment is managed.